The weekly summaries reaching a utility's regulatory counsel have grown so long that he deletes them unread, while a colleague at another firm complains that hers are nearly empty. Both use the regulatory-legal plugin from Anthropic's claude-for-legal repository. According to its cold-start-interview skill, when a digest feels too noisy or too quiet, the fix is usually in the plugin's configuration file at `~/.claude/plugins/config/claude-for-legal/regulatory-legal/CLAUDE.md`.

The skill names the three settings that people tune most often. The watchlist holds the regulators the user actually cares about. The materiality threshold decides what counts as immediate, digest or FYI. The check cadence is daily or weekly. Either lawyer can open the plain-text file, review those three settings, and edit them directly.